**Q: I listed a few commands in `sandbox.excludedCommands`, and I assumed that list counts everywhere in Claude Code, including when I run `claude mcp serve`. It doesn't seem to. Bug?**

It's deliberate. Claude Code 2.1.326 (November 16, 2026) changed `claude mcp serve` to ignore the `sandbox.excludedCommands` setting. Whatever you put in that list has no effect under this command:

```
claude mcp serve
```

Editing the list won't help, because the setting as a whole is ignored there. The change named only `claude mcp serve`. If your setup relied on those exclusions under that command before 2.1.326, plan for them no longer applying.